Init, auth, join and start are handled by one state machine in the Android design that the partner-built Zoom plugin for Claude describes for Zoom Meeting SDK apps. That state machine is called the meeting orchestration layer. The Activity, Fragment or Compose wrapper sits apart from it, and the plugin's guide names this wrapper the app UI layer.